**Choosing the trigger for an email-agent listener**

Five kinds of mailbox activity and one kind of timer can start a TypeScript listener script in the Claude Agent SDK email-agent demo. Work that should follow an incoming message uses `email_received`, and work that should follow a message the user sends uses `email_sent`. Starring corresponds to `email_starred`, archiving to `email_archived`, and adding a label to `email_labeled`. A job driven by the clock through cron, such as a daily summary, uses `scheduled_time`. The chosen name goes in the listener's `config.event`.